A plain HTTP request from Claude Tag can still get to a host that a Bundle blocks, and so can Claude's fetch tool. In an Anthropic-hosted environment, neither is subject to domain entries, the Bundle's allow and block rules, and the same holds for some package installs. Closing the gap for fetched pages and plain HTTP means pairing the block with an environment that doesn't allow the host, because the control for this traffic is the environment's network access setting. Claude Enterprise organizations manage the block itself through the beta Claude Tag API.